`clear_at` marks a turn-scoped system message in the Claude Messages API. It is in beta on the Claude API, Claude Platform on AWS, Amazon Bedrock, Vertex AI and Microsoft Foundry, under `mid-conversation-system-clear-at-2026-08-21`; on Bedrock and Vertex, pass that value as a beta. The supported models are those of mid-conversation system messages: Claude Opus 5, Opus 5.6, Opus 5.5, Opus 4.8, Fable 5, Fable 5.1, Fable 5.2, Mythos 5, Mythos 5.1, Mythos 5.2, Sonnet 5.6, Sonnet 5.5 and Haiku 5.5. Claude Sonnet 5 is not among them.